**We run Claude Code through Amazon Bedrock. My VS Code extension is on 2.1.300, and I understood that anything from 2.1.299 shows mod drawings. Why is the chat panel still showing none?**

Version 2.1.299 isn't enough for your setup. A Claude Code VS Code extension older than 2.1.304 draws nothing for mods when the session doesn't fetch feature flags, and Amazon Bedrock sessions skip that fetch. So do sessions on Google Cloud's Agent Platform and Microsoft Foundry, along with some others, such as a Claude apps gateway session. You have two ways out: update the extension in VS Code's Extensions view, or run `claude` in VS Code's integrated terminal instead of using the chat panel. Only drawing is affected in the meantime, and the mod's other hooks still run.